The candle company's store assistant is moving to Claude Managed Agents, and the developer wonders what replaces the approve button that staff click today before a discount goes live.

In Claude for commerce, an open-source blueprint for commerce agents, the merchant agent stages each proposed write, and a person must approve it before it applies. The mechanism depends on the runtime:

| Runtime | How a person approves |
| --- | --- |
| Messages API | A button in the merchant portal |
| Claude Agent SDK | A confirmation prompt in the console |
| Claude Managed Agents | An always-ask permission policy on the apply tool |

After the move, the developer relies on the always-ask policy on the tool that applies staged changes. All three mechanisms sit outside the conversation. A staff member who replies "go ahead" in chat has approved nothing on any runtime.